**Requiring a plugin for everyone who uses Claude Code in an organization**

Some organizations trust a particular Claude Code plugin and want it switched on for their members by administrative decision. An administrator gets that result by force-enabling the plugin in managed settings, the mechanism Claude Code provides for enforcing organization-wide plugin controls. In exported OpenTelemetry data, a plugin that managed settings enable shows `org` as its `plugin.scope` value in the plugin loaded event, which helps identify it afterward.